**Q: Two products here use the Claude API's web search tool. One prints Claude's reply as is, and the other runs it through a rewriting step first. Same citation rules for both?**

The rules differ. The product that displays the API output directly to end users must include citations to the original source. Each response supplies the material for this: the `web_search_result_location` objects in the `citations` array of Claude's `text` blocks carry the source's `url` and `title`.

The product with the rewriting step is modifying the output before display, a category that includes reprocessing it or combining it with your own material. For that product, display citations as appropriate based on consultation with your legal team.